**Looking up the lineup as well as down**

A developer who wants shorter waits from the Claude API might test only the models below the one already deployed. That leaves out half of the candidates, since current-generation models above it are measured too. An earlier-generation model joins them when it is what the project runs today or when the user requests it, and otherwise stays out. These rules set the model axis of the sweep over model, effort and thinking in a measured latency search, where many changes are compared on an eval.